**Running a stored Zoom webhook through processing code again**

Once a Zoom webhook body has been saved as a JSON file, replaying it takes two steps: turn the file back into an object, then hand that object to the processing function.

```javascript
const payload = JSON.parse(fs.readFileSync(filename));
await processWebhook(payload);
```

Here `fs` is the Node.js module loaded with `require('fs')`, and `filename` identifies the saved webhook. The partner-built Zoom plugin for Claude, published in Anthropic's knowledge-work-plugins GitHub repository, wraps these two statements in its testing guide as an async function named `replayWebhook(filename)`.